**I thought every image had to be base64-encoded before going to the Claude API. Is that still the only way?**

No. In the Claude API TypeScript SDK, an image content block (`type: "image"`) can get its image through either of two source types. Set `source.type` to `"url"` when the image is reachable at a URL. Set it to `"base64"` when you want the image data embedded in the request itself, which suits a local file.

```typescript
// Image reachable at a URL
{ type: "image", source: { type: "url", url: "https://example.com/image.png" } }

// Image data embedded in the request (imageData is a base64 string)
{ type: "image", source: { type: "base64", media_type: "image/png", data: imageData } }
```

Either block goes in the `content` array of a user message passed to `client.messages.create`.